# Questions and answers: recurrence and versions in the NCR contract

**Which contract is this?**
It is the handoff contract for the nonconformance report (NCR) in the claude-for-manufacturing plugin of the GitHub repository anthropics/claude-plugins-official. The `ncr-writeup` skill emits an NCR, and the `root-cause-capa` skill consumes it.

**Does it show a filled-in record?**
Yes. An abbreviated sample in YAML, at contract version 4, covers one measurement, containment across all five locations and a recurrence. The site, people, customer and part numbers in it are invented. Its recurrence block describes an earlier fix that failed:

```yaml
recurrence: recurrence_prior_capa_failed
related_records:
  - { ref: NCR-2025-0912, date: 2025-11-04, what_matched: "same characteristic, same operation, same cell", fix_held: false }
prior_ncrs_found: 1
history_searched: true
```

**What if `recurrence` is `no_searchable_history` instead?**
Then `root-cause-capa` degrades, which means that it continues in reduced form. It has to state that history could not be searched, and it may never take the value to mean a first occurrence.

**Can earlier NCRs exist alongside that value?**
They can, because `recurrence` judges whether a fix held while `prior_ncrs_found` counts earlier NCRs. When the count is above zero and `recurrence` is `no_searchable_history`, the skill reports that prior NCRs exist and that nobody can judge whether a fix held.

**How are older records treated?**
When a version 3 NCR lacks the version 4 fields, `root-cause-capa` notes that the record predates those fields. It treats `qty_suspect`, the number of suspect parts, as possibly a minimum, and it does not consider an escape of parts to a customer ruled out.